In Claude Cowork, the virtual machine (VM) is where Claude executes shell commands when a task runs on your own computer. Commands inside the VM can reach only the hosts that your network settings permit. Being reachable doesn't always mean full access, because some hosts are download-only during a task: a command can pull from them while uploads are blocked. The download-only hosts are `github.com`, `registry.npmjs.org`, `registry.yarnpkg.com` and `crates.io`, and the upload block is lifted when the network setting allows any website or all domains.